# Who wrote it decides where it goes: placing text in a Claude conversation

An agent harness on the Claude API can put text in the top-level `system` field, a mid-conversation system message (`role: "system"`), the text of a `user` message, or a `tool_result` block. These positions carry different authority. Claude follows a system message as the developer's own instruction, so the author of a text determines its proper place.

**Files and memory.** An instruction file that only the developer controls can go in a system message. A file that the user expects Claude to follow can go in a user message. The third kind is an instruction file other people can edit, such as `AGENTS.md` or `CLAUDE.md`, or stored memory, that the user would not expect Claude to trust. It belongs only in a `tool_result` block, starting with its first version. System messages and user text are wrong for it, and so is `system` in new conversations.

**The user's words during a task.** Claude Sonnet 5.5 and Claude Haiku 5.5 are trained to resist prompt injection through tool results. A system message directly after a tool result may look like untrusted text to these models and be ignored. The user's words therefore go in a `text` block after the last `tool_result`, inside the same `user` message.

**Harness notices.** On these two models, a reminder gets its own mid-conversation system message after that `user` message and never shares a block with the user's words. Frequency matters on Claude Sonnet 5.5, which can ignore the developer's instructions and reminders if they follow every tool result.

Preserved thinking checks that the conversation before a replayed `thinking` block is unchanged. The user text block and the system message both only append, so choosing between them does not affect that check.